`max_tokens` and tool definitions are both validated by the Claude API. A `max_tokens` value above the limit of the chosen model returns a 400 validation error, and so does a tool definition whose schema is invalid. The error type for status 400 is `invalid_request_error`, which is not retryable: lower the `max_tokens` value to fit the model or correct the tool's schema before sending the request again.